# From signup to steady traffic: a timeline of one Claude Platform user profile

A user profile is the record on Claude Platform that stands for one end customer, meaning a customer you serve through the Claude API. This timeline follows one for a customer who has just signed up for a scheduling app.

**Signup.** The app's backend calls `POST /v1/user_profiles`. Onboarding is a convenient moment for the call, though the only timing rule is that the profile exists before the first request that carries its ID. The backend doesn't yet know the customer's country, so it sends nothing for that field. Anthropic needs no identifying information about the customer to create or use the profile.

**Seconds later.** The response contains an opaque ID beginning with `uprof_`, and the backend writes it to the customer's database row. Saving it matters because the endpoint isn't idempotent. A second call would produce a second profile, even if it sent the same `reference_id` (the app's own ID for the customer).

**Every day after.** Each request made for this customer carries the stored ID. Anthropic can therefore separate this traffic from the app team's own usage and from every other customer's requests.

**Week three.** The customer fills in billing details, and the country becomes known. Leaving it out at signup was the right choice: a value in `external_user_details` can be replaced afterward but never cleared, so a placeholder could have been removed only by overwriting it with another value.

**If something goes wrong.** Should Anthropic take a safety enforcement action over this customer's traffic, such as a restriction or a ban, the action can apply to this one profile instead of the app's whole organization.